# Practice exercise with answers: point three SDK clients at Claude's US regional Bedrock endpoint

**Setup.** Three small programs call Claude Opus 4.6 on Amazon Bedrock's `bedrock-runtime` endpoint with the model ID `global.anthropic.claude-opus-4-6-v1`. One is in Python, one in TypeScript and one in Java.

**Questions.** (1) Which setting makes these calls global? (2) Write each call for the US regional endpoint (CRIS), which routes through a fixed geography. (3) What installation detail matters for this model?

**Answer 1.** The model ID's prefix decides it entirely. `global.` selects the global endpoint, and a regional prefix such as `us.` selects a regional one.

**Answer 2.** The model ID becomes `us.anthropic.claude-opus-4-6-v1`, sent to a region that `us.` covers. Python passes `aws_region` to `AnthropicBedrock`:

```python
from anthropic import AnthropicBedrock

client = AnthropicBedrock(aws_region="us-west-2")
message = client.messages.create(
    model="us.anthropic.claude-opus-4-6-v1",
    max_tokens=256,
    messages=[{"role": "user", "content": "Hello, world"}],
)
```

TypeScript spells the option `awsRegion`:

```typescript
import AnthropicBedrock from "@anthropic-ai/bedrock-sdk";

const client = new AnthropicBedrock({ awsRegion: "us-west-2" });
const message = await client.messages.create({
  model: "us.anthropic.claude-opus-4-6-v1",
  max_tokens: 256,
  messages: [{ role: "user", content: "Hello, world" }]
});
```

Java attaches `com.anthropic.bedrock.backends.BedrockBackend` to the client. `BedrockBackend.fromEnv()` relies on the default AWS credential provider chain:

```java
AnthropicClient client = AnthropicOkHttpClient.builder()
    .backend(BedrockBackend.fromEnv())
    .build();

var message = client.messages().create(
    MessageCreateParams.builder()
        .model("us.anthropic.claude-opus-4-6-v1")
        .maxTokens(256)
        .addUserMessage("Hello, world")
        .build());
```

**Answer 3.** Models numbered 4.6 or lower don't support API version `2026-10-21` on Bedrock. The latest SDK sends that version by default, and a 400 error can result. Pin the last major version before it, which is `pip install -U "anthropic[bedrock]<2"` for Python and `npm install @anthropic-ai/bedrock-sdk@0` for TypeScript. The Java SDK also stays pinned to an earlier version.